`multiSelect` is the AskUserQuestion parameter that controls whether a user of a Claude Code slash command may pick more than one option. Set to `true`, it allows any combination: none, some or all. The plugin-dev plugin's command-development skill shows it on a features question in its interactive-commands reference:

```markdown
Question: "Which features do you want to enable?"
Header: "Features"
multiSelect: true  // Allow selecting multiple
Options:
  - Logging (Detailed operation logs)
  - Metrics (Performance monitoring)
  - Alerts (Error notifications)
  - Backups (Automatic backups)
```

Mutually exclusive choices, such as an authentication method, should use `multiSelect: false`.